A Claude Team plan holding three Standard seats and two Premium seats earns $260 USD in Claude API credits a month: $60 USD from the Standard seats at $20 USD each, and $200 USD from the Premium seats at $100 USD each. If the team adds a third Premium seat, the credit becomes $360 USD, but only from the next month. Each credit reflects the seats present at the start of its billing month.